An admin who wants to cap what a single Slack channel spends on Claude Tag, or check how much each channel has spent, doesn't need a separate screen from the one used for the organization-wide cap. Per-channel limits, the per-channel spend breakdown and the organization's monthly spend limit all live together on the Claude Tag usage page: `claude.ai/admin-settings/usage/claude-tag`. Access isn't universal. Reseller-billed organizations can't open it, and hybrid desktop deployments, single-seat Team plans, trials that haven't enabled usage billing and admins without billing visibility are redirected to their personal settings.